**`gen_ai.conversation.id` on Managed Agents API spans**

On the turn, model-request and tool spans that the Claude API emits for Managed Agents, `gen_ai.conversation.id` holds the thread ID. A thread is one agent's conversation inside a session: a single-agent session has one, and a multi-agent session has one per subagent. Grouping spans by this attribute and ordering them by start time lets you read a thread as a transcript. The value is unrelated to the `conversation_id` that you set yourself, which tags only SDK spans. API tracing is in beta, so attributes can change.